# Study notes: model selection and context checks in Claude Code 2.1.72–2.1.74

Three Claude Code releases in March 2026 touched which model handled a task and how a user could examine context use. The changes operated at different levels.

**Provider default.** Claude Code 2.1.73 (March 11, 2026) changed the default Opus model to Opus 4.6 on three platforms: Bedrock, Vertex, and Microsoft Foundry. The earlier default there was Opus 4.1.

**Model picker.** The `modelOverrides` setting, also added in 2.1.73, maps model picker entries to custom provider model IDs. A team that reaches models through Bedrock inference profiles can use it to tie a picker entry to an inference profile ARN.

**Single agent invocation.** Version 2.1.72 (March 10, 2026) restored the `model` parameter on the Agent tool, which overrides the model for one invocation. Another tool change in that release was the new `ExitWorktree` tool, used for leaving an `EnterWorktree` session.

**Context check.** Version 2.1.74 (March 12, 2026) added actionable suggestions to `/context`. The command began to identify:

- context-heavy tools,
- memory bloat,
- capacity warnings.

It paired these findings with specific optimization tips.

**Matching the mechanism to the need.** Use `modelOverrides` when a picker entry must resolve to a provider-specific ID. The Agent tool's `model` parameter applies when only one agent call needs a different model. Run `/context` when the question is what is taking up context and how to reduce it.